Before following any setup steps, Tendai, a physics graduate student with a freshly wiped laptop, wants to know what has to be on the machine for a Discord bot to talk to Claude Code.

The Discord plugin for Claude Code, from Anthropic's `claude-plugins-official` repository, lists Bun as its prerequisite. The plugin works through an MCP server, the program that passes the bot's messages to Claude, and that server runs on Bun. Tendai can install Bun with one command:

```sh
curl -fsSL https://bun.sh/install | bash
```

Bun's site is https://bun.sh. With Bun installed, Tendai can move on to the rest of the setup, which begins with creating an application and a bot in the Discord Developer Portal.